# Comparison: The Four Colors of Golden Hour

The Golden Hour theme belongs to theme-factory, a skill in Anthropic's anthropics/skills repository on GitHub. Its palette has four entries, and each one pairs a color name with a hexadecimal code and a short statement of its role.

| Color | Hex code | Role |
|---|---|---|
| Mustard Yellow | `#f4a900` | Bold primary accent |
| Terracotta | `#c1666b` | Warm secondary color |
| Warm Beige | `#d4b896` | Neutral backgrounds |
| Chocolate Brown | `#4a403a` | Dark text and anchors |

The first two roles are stated by rank, as primary and secondary. The last two are stated by the job that the color does on a page, one behind the content and one in the content.

Warm Beige and Chocolate Brown form a contrasting pair. Warm Beige, `#d4b896`, is the only entry assigned to backgrounds, and the theme calls those backgrounds neutral. Chocolate Brown, `#4a403a`, is the only entry assigned to text, and it has a second duty because the same role covers anchors. To find the text color, look for the brown, and to find the background color, look for the beige.

These four colors are meant for particular kinds of material. Golden Hour is listed as best used for artisan products, cozy lifestyle content, fall campaigns, hospitality brands and restaurant presentations. A hospitality brand's page that followed the stated roles would, for instance, carry `#4a403a` text over a `#d4b896` background.